"How far off does a bill have to be before someone tells me?" asks the owner of a small print shop who has never written a rule for it. The ap-processor skill in Anthropic's small-business plugin tells Claude to ask the owner once for these tolerances, the allowed gaps between documents, and to remember the answer.

For an owner with no policy, the skill supplies defaults:

- **Price variance:** flag above 2% or USD 25 per line, whichever is larger.
- **Quantity variance:** flag any overage at all.
- **Freight and fuel surcharges not on the purchase order (PO):** flag above USD 50.
- **Total variance:** flag above 1% of PO value.

On a USD 2,000 line of paper stock, 2% is USD 40, so the price limit is USD 40. On a USD 500 line, 2% is USD 10, so USD 25 applies.